Say a developer requests a small code change and never states whose code it is. The likely result, going by Anthropic's tests on small coding tasks, is an addition to the existing structure plus a report of nearby problems, without fixes for them. These were tendencies seen with prompts silent on ownership. Stating who owns the code is one of the things to check when carrying prompts over to Claude Fable 5.2.